Error-handling code often needs to log which Claude API request failed. If the API sent back an error response, the SDK error itself holds the request ID, the unique identifier of that request. Spelling and capitalization depend on the language:

| SDK | Accessor on the error |
| --- | --- |
| Python, Ruby | `request_id` |
| TypeScript | `requestID` |
| C#, Go | `RequestID` |
| Java | `requestId()` |
| PHP | `getRequestID()` |
| Rust | `request_id()` |

For a request that succeeds, the ID is read from the response instead.